`status`, the outcome recorded for each rep (each repeated run) of an eval case, is one of two things to inspect when the claude-api skill's lite report shows a blank column for a variant. If every rep of that variant ended with a non-ok `status`, the column stays empty. The other suspect is `grade`, which has to be a `{metric_id: number}` dict. The lite report needs one more check: the variant and case counts in its header should match what was run.